Tanium Cloud supports co-management with Microsoft Intune. Its Claude Marketplace listing gives the purpose as unified, real-time device management across an organization's estate, meaning its full set of devices. The listing names this Intune support as a capability of its own, alongside Tanium Cloud's integrations with the Microsoft security stack.